A home-made migration plan for a chess club's tournament-pairing agent includes a step where the developer looks up storage volume names by hand and types them into the new version's configuration. Self-hosted Claude Managed Agents already ships a script for that job on Docker Compose.

The new archive contains `compose/keep-names.sh`. Run from the old stack's Compose directory while that stack is up, it records the database and volume names in `.env`. That file then goes to the new Compose directory together with `compose.config.yaml`, and the recorded names are how the upgraded stack finds the existing data:

```bash
sh "$releases/<archive>/compose/keep-names.sh" && cp .env compose.config.yaml "$releases/<archive>/compose/"
```

Here `releases` holds the full path of the permanent directory where the archive was extracted, and `<archive>` is its file name without `.tar.gz`. A failed command must be resolved before the new files are edited.